**No need to guess whether the server restarted**

Kenji's client renews its callback registration with a GitHub MCP server every hour. His code has grown branches that try to detect a server restart or a lapsed registration, sending a saved position only in those cases for fear of duplicate replays.

The MCP Events extension (SEP-3415, created 2026-10-05, status Final) replaces those branches with one rule for webhook clients: persist whichever cursor (delivery position marker) arrived most recently, and pass it on every `events/subscribe` refresh. Cursors come from two places with the same semantics, the delivered payloads and the subscribe or refresh responses.

If the subscription is live, the supplied cursor is at or behind the server's in-flight position, so the server treats it as a no-op and delivery continues uninterrupted. If the subscription lapsed or the server restarted, the cursor becomes the replay point, honored for event types backed by a durable upstream.